Priya maintains a small web app and keeps copying chunks of source files into Claude one at a time whenever she has a question about her code. The answers suffer because Claude only sees the fragments she remembered to paste.

The GitHub integration in the Claude apps removes that copying. It brings GitHub content into Claude in two ways: she can add a whole repository to a conversation, or add chosen files and folders from a repository to a project. Claude then reads the code and answers her development questions with that context. For a one-off question, she connects her GitHub account to Claude, selects **+** in the chat, and chooses **Add from GitHub**. For ongoing work, she opens a private project, selects **+** in its project knowledge section, and chooses **GitHub**.